Kenji, the founder of a two-person startup that builds on Claude, keeps a folder of signed supplier paperwork. Anthropic's document on data processing is missing from it, and he has drafted an email asking someone at Anthropic whether such a document exists and where he would put his signature.

He can check the Claude Help Center before sending that email. Anthropic has a Data Processing Addendum, abbreviated DPA, and the Help Center at support.claude.com explains how to view it and how to sign it. The article is titled "How do I view and sign your Data Processing Addendum (DPA)?" and sits in the "Privacy and legal" collection, at https://support.claude.com/en/collections/4078534-privacy-and-legal. Kenji opens the collection, selects that title and follows its explanation for both reading and signing the addendum.